**The Beehiiv plugin for Claude: scope and contents**

The Claude plugin marketplace lists a plugin named Beehiiv, which covers beehiiv, a newsletter, podcast and community platform. Its listing names six kinds of work: drafting and editing posts, managing subscribers and segments, setting up automations, scheduling podcast episodes, moderating communities and reading analytics.

Among the components included in the plugin are these six:

- audit-website
- automation-dropoff
- brand-newsletter
- build-segment
- design-website
- draft-post

Two of them match the first two kinds of work closely.

The component for writing is draft-post. According to the listing, it writes a new beehiiv post draft in the publication's own voice. The starting material can take five forms: notes, a transcript, an outline, a link or a topic. It is meant for someone who wants a new issue, and also for someone who wants their first post.

Subscriber work is handled by build-segment. A segment is a group of subscribers that fit a description. The publisher describes an audience in plain language, and build-segment turns that description into a beehiiv subscriber segment. It also reports how many readers the segment matches. The listing recommends it when someone wants to find, group, target or count subscribers.

The two components differ in what they return. With draft-post the result is a draft of a post, while build-segment produces a segment together with a count of matching readers.